Benefit payments, emergency response and public health depend on critical services that government agencies must shield from disruption by cyber attacks. Anthropic makes this point and adds a claim of its own: "Claude helps teams know where they are vulnerable and what to fix first." Both statements appear in Anthropic's November 30, 2026 announcement that Claude Mythos 5.2 is available in AWS GovCloud (US).